**The connector "Always allow" button in Claude for M365**

"Always allow" is a button on a connector's approval card in the Claude for M365 add-ins, with labels such as "Always allow FactSet tools". No `disabled_features` slug and no other configuration key removes it. An admin who wants to keep a connector from users leaves its server out of the `mcp_servers` key. If the add-in is managed from the Enterprise Admin Console, the admin withholds the server there instead.